**Flashcards: Claude refusal and fallback costs**

Fallback is the retry of a declined request on another Claude model. Cover each answer and recall it.

**Q.** In Anthropic's pricing example, Claude Opus 5.5 declines 20,000 uncached input tokens before any output. What does the refusal cost?
**A.** It costs $0.08 USD if billed, at $4 per million input tokens, and $0 if not billed.

**Q.** Claude Opus 4.8 then answers in 1,000 tokens. What does the retry cost?
**A.** It costs $0.125 in both cases: $0.10 of input at $5 per million and $0.025 of output at $25 per million, assuming an equal input count on both models.

**Q.** What are the two possible totals?
**A.** They are $0.125 with an unbilled refusal and $0.205 with a billed one.

**Q.** What happens to a cached conversation when a retry goes to another model?
**A.** Each prompt cache belongs to one model, so the retry writes the conversation to the fallback model's cache.

**Q.** What does fallback credit do?
**A.** It bills the already cached part at the cache read price instead.

**Q.** How does server-side fallback report several attempts?
**A.** One response reports each of them.

**Q.** Which models does refusals and fallback pricing list as supported?
**A.** It lists `claude-opus-5-6`, `claude-opus-5-5`, `claude-opus-5`, `claude-sonnet-5-6`, `claude-sonnet-5-5`, `claude-haiku-5-5`, `claude-fable-5-2`, `claude-fable-5-1`, `claude-fable-5`, `claude-mythos-5-2`, `claude-mythos-5-1`, and `claude-mythos-5`.